**Does the way I unlink change whether the customer gets an email?**

It does. For Linked billing customers (Claude Platform OAuth, beta), the route determines what Anthropic sends:

| Where you unlink | Email from Anthropic |
| --- | --- |
| Claude Console | None |
| Back end, through `auth.claude.com` | Sent to the customer's Admin and Billing members |
| Back end, through the Claude API | Sent to the customer's Admin and Billing members |

Don't rely on the back-end email as your notice, though. Anthropic gives no guarantee that an email is sent or delivered. Send your own message each time you unlink someone, whichever route you take, because new requests that bill them typically stop within about 10 seconds.